**Choosing what a TypeScript server forwards from a Claude stream**

A server that sits between Claude and a web page has two options for streamed output, and the choice depends on whether users may see more than the answer text.

**Option A: forward everything.** The server returns `new Response(stream.toReadableStream())`, and the browser reads it with `MessageStream.fromReadableStream(res.body!)`. This pair is built into the Claude TypeScript SDK, so no custom wire format has to be designed, and the browser needs no API key. It filters nothing. Thinking events and tool-call events arrive in the browser along with the rest.

**Option B: forward text only.** This suits a product whose users shouldn't see thinking or tool calls. The server inspects events and passes on the text, which requires knowing what each event is.

| Level | Event | Frequency and meaning |
| --- | --- | --- |
| Whole message | `message_start` | Once, first, with metadata |
| Whole message | `message_delta` | Message-level updates |
| Whole message | `message_stop` | Once, last, message complete |
| One block | `content_block_start` | A text or `tool_use` block begins |
| One block | `content_block_delta` | Every token or chunk |
| One block | `content_block_stop` | A block is complete |

Text lives at the block level, in those `content_block_delta` events whose delta type is `text_delta`:

```typescript
for await (const event of stream) {
  if (
    event.type === "content_block_delta" &&
    event.delta.type === "text_delta"
  ) {
    sendToBrowser(event.delta.text); // the application's own function
  }
}
```

In this snippet `stream` comes from `client.messages.stream()`. All other events, including the start and stop markers around a `tool_use` block, stay on the server.